`CMA_INFERENCE__THINKING_BINDING` corresponds to `inference.thinking_binding`, the setting behind returning a model's earlier thinking on each call from a self-hosted Claude Managed Agents server. While it is on, the server sends the `thinking.block_binding` field and the `thinking-binding-controls-2026-08-01` beta, so that the model keeps its reasoning. It works with `anthropic`, `bedrock`, and `gateway` with `format: anthropic-messages`, and with no other provider or format. Where it is off or unavailable, models that omit thinking text by default lose their earlier reasoning, and no error appears.